**Input-token fields on a Managed Agents thread's `usage`**

`usage.input_tokens` is one of four fields that together make up a thread's total input in the Managed Agents beta API. The others are `usage.cache_read_input_tokens` and the two cache-write counts, `usage.cache_creation.ephemeral_5m_input_tokens` and `usage.cache_creation.ephemeral_1h_input_tokens`. On threads with no cache activity `usage.cache_creation` is None, so Python code has to test it first.

```python
def total_input(u):
    cache = u.cache_creation  # None on threads with no cache activity
    return (
        u.input_tokens
        + u.cache_read_input_tokens
        + (cache.ephemeral_5m_input_tokens if cache else 0)
        + (cache.ephemeral_1h_input_tokens if cache else 0)
    )
```